The Wyndham Hotels and Resorts listing in the Claude marketplace sorts example Wyndham brands into three tiers. Its economy brands include Super 8, Days Inn, Microtel and Travelodge. Midscale is represented by La Quinta, Baymont, Ramada and Wingate. For upscale, the listing names Wyndham, Wyndham Grand, Dolce and Registry Collection Hotels. These brands are given as examples of each tier.